**Keeping your incident review standards for next time in Claude Cowork**

A few minutes of conversation is enough to make Claude Cowork follow your standards on future incident reviews. During the task, explain your rules, for instance the tone guide and the wording you use for service-level agreement (SLA) credits. Next, ask Claude to turn what the task has done so far into a skill, giving it a name such as `/incident-review`. Look the result over afterward, and if Claude has not yet saved the skill, save it yourself.